Before an edit proposed by Claude becomes part of a Word document, a person should read it and decide whether to keep it. Word's native review pane is where that decision happens, since each revision can be accepted or rejected there. Anthropic states the rule without exceptions for users of the Claude for Word add-in (Pro, Max, Team, and Enterprise plans): tracked changes are always reviewed first and accepted only afterward.